**Planning a long session that depends on cached prefixes**

A tutoring app that runs lengthy Claude conversations and counts on prompt caching has a decision to make before the first turn. If its model cannot change level through a `system` message (the cache-preserving feature named per-message effort), then one level must be chosen up front and used for every request, since varying the request-wide value can invalidate cached prefixes. The value to hold steady is the top-level `output_config.effort` of the Messages API.